**Maintainer notes: a shared helper library for building agent tool lists**

Our internal library assembles `tools` for Claude Managed Agents (beta) in Python, Java, C# and Go. These notes record three behaviors that contributors must preserve.

**Build toolset entries per tool.** The built-in toolset, `agent_toolset_20260401`, is adjusted through `configs` (`Configs` in C# and Go). The SDKs model an entry as a union with one member for each built-in tool, discriminated by `type`. Where an SDK wants typed values instead of dictionaries or hashes, the union is the element type of the array, so the helper constructs the member that belongs to the tool in question. Python code can pass a plain dictionary such as `{"name": "web_fetch", "enabled": False}`.

**Do not require `type` on input.** Callers may omit it, because the server infers it from `name`. An entry limited to `name`, `enabled` and `permission_policy` is valid either way, and the SDK typing does not change the serialized JSON. Responses always contain `type`, so tests that compare a request with its response must allow for the added field.

**Treat permission checks on custom tools as shared work.** A custom tool is executed by the calling application. It can carry its own policy:

```json
{
  "type": "custom",
  "name": "storage_read",
  "description": "Reads one stored object by its slug. Use it when the slug is known. It does not list or modify objects.",
  "input_schema": {
    "type": "object",
    "properties": {"slug": {"type": "string", "description": "Object slug"}},
    "required": ["slug"]
  },
  "permission_policy": {"type": "auto"}
}
```

With `{"type": "auto"}`, the server checks each call, and our dispatcher must run only the calls that are allowed. The field is `permissionPolicy` in Java and PHP and `PermissionPolicy` in C# and Go.